A Claude Code session share link, which lets others read a cloud or Remote Control session, can't always be restored once it stops opening. Restoration is impossible if the session was deleted, or if the session became one that can't be shared because it may hold content recipients shouldn't see. It is also impossible for a **Public** link when the sharer afterward moved their personal account into an existing organization.